**`gid` and compact records in Asana**

`gid` is the string that keys every object in the Asana REST API. A compact record is the minimal form of an object, and it carries three fields only:

```
gid
name
resource_type
```

Any further field has to be requested by expanding the record with `opt_fields`. These rules come from the endpoint reference in the asana-api skill, which is part of the asana plugin in Anthropic's repository anthropics/claude-tag-plugins.